**Measuring a request that includes an output format**

Before launching a large extraction run, Sofia wants to know how big each request is. Her Ruby script counts tokens for the messages alone and leaves out the output format, because she assumed the counting call would not take it.

It does. In the Anthropic Ruby SDK, `anthropic.messages.count_tokens` also supports `output_config`, the parameter that structured outputs use to constrain Claude's reply to a JSON schema. Sofia can pass the same format class to the count that she passes to the real request:

```ruby
result = anthropic.messages.count_tokens(
  model: "claude-sonnet-5-6",
  messages: [{role: "user", content: "give me some famous numbers"}],
  output_config: {format: Output}
)
```

`Output` here is her class inheriting from `Anthropic::BaseModel`. She gives `count_tokens` the model, the messages and the `output_config` value, and no longer strips the format out beforehand.